Developers who want Claude to see the screen after each group of desktop actions have two routes with the computer use toolset, `computer_toolset_20260801`. One lives in application code: when a batch action (multiple tool calls returned in a single response) lacks a closing `screenshot`, attach an `image` block to the last `tool_result`. The other route leaves the request to Claude and relies on prompting: say in the system prompt that every batch should end with a screenshot.